A tunnel CA, meaning the certificate authority of a Claude Enterprise MCP tunnel, has to be replaced by the people who run the tunnel. The tunnel stack does not renew it, and requests fail once it expires. Finish the replacement before the CA's expiry date. If you supplied a CA and its key when you deployed, the cutoff is earlier: complete the replacement more than 90 days before that date.